Dmitri's research assistant answers a question with one API call, but the token totals swing widely from call to call. He suspects several things happen on the server within a single request and wants to see where the tokens go.

The beta Messages API (`POST /v1/messages`) breaks this down in `usage.iterations`, a per-iteration token usage breakdown that can also be null. Each entry represents one sampling iteration with its own input and output token counts and cache statistics. The `type` field tells the entries apart:

- `message`: a model sampling iteration
- `compaction`: a server-side summary of the context being closed
- `advisor_message`: an advisor sub-inference
- `fallback_message`: the fallback-model attempt that served the response

In Python, on the parsed JSON response:

```python
for entry in response["usage"].get("iterations") or []:
    print(entry["type"], entry["input_tokens"], entry["output_tokens"])
```